The speed-to-lead skill in Anthropic's Small Business plugin warns that its digest, the owner's summary of a scheduled run, must not become an unsorted list of everything that happened. The owner reads the first section and acts, so hot leads buried in a chronological list mean the digest has failed at its only job. The skill's rule is "Hot first, always," even if that is the only section with anything in it.